**Q: New admin here. With the HIPAA configuration applied, who looks after the Cowork data on employee computers, Anthropic or us?**

Your organization does. Cowork (local mode), meaning Cowork running as a local session in Claude Desktop, stores task data on each member's computer, and securing and deleting that data is your organization's responsibility.

Claude Desktop handles one piece for you. With the HIPAA configuration applied, it deletes task folders that have been inactive for longer than the `cleanupPeriodDays` setting, apart from folders for background sessions that Dispatch created. It doesn't automatically delete the data that Cowork keeps between tasks, the `vm_bundles` folder, the Cowork files folder, or folders that a member connects to a task. Plan for those locations on every macOS and Windows computer that you manage.